Production readiness for a Claude support chatbot is determined through evaluation. Prompting often requires testing and optimization before it reaches that bar. Anthropic recommends evaluating the chatbot's performance with a systematic process that combines quantitative and qualitative methods. Building a strong empirical evaluation around the success criteria that you defined then allows you to optimize the prompts.